A streamed reply from the Claude Messages API can finish without raising any error and yet be incomplete. An app therefore needs to find out why Claude stopped writing. In the Anthropic Python SDK, the answer is the reply's `stop_reason`, which code reads after the text loop from `stream.get_final_message()`. In this example the client comes from `anthropic.Anthropic()`, and the three dots replace the `model`, `max_tokens` and `messages` arguments.

```python
with client.messages.stream(...) as stream:
    for text in stream.text_stream:
        print(text, end="", flush=True)
    reply = stream.get_final_message()
    stop_reason = reply.stop_reason
```